The infrastructure README of anthropics/riv2025-long-horizon-coding-agent-demo, an archived demo repository, lists five useful AWS CDK commands for working with its stack. They list stacks, show the synthesized CloudFormation template, compare the deployed stack with the current state, deploy, and destroy. The final command carries a warning, because destroying the stack deletes resources.

```bash
cdk list      # list all stacks
cdk synth     # show synthesized CloudFormation template
cdk diff      # compare deployed stack with current state
cdk deploy    # deploy stack
cdk destroy   # destroy stack (WARNING: deletes resources)
```